**Marking a lookup tool as one that changes nothing**

A transit agency developer, Rafael, exposes a bus timetable lookup through a Model Context Protocol (MCP) server. The tool only reads schedules, and he wants client applications to be told that calling it leaves everything untouched.

`readOnlyHint` says exactly this. It belongs to `ToolAnnotations`, the optional properties in a tool's `annotations` field, defined in MCP specification version 2026-07-28. When `readOnlyHint` is `true`, the tool does not modify its environment. The default is `false`, so Rafael has to set it explicitly:

```json
{
  "name": "get_timetable",
  "description": "Returns departures for a bus route",
  "inputSchema": {
    "type": "object",
    "properties": { "route": { "type": "string" } },
    "required": ["route"]
  },
  "annotations": { "readOnlyHint": true }
}
```

The value is a hint without a guarantee. Clients that treat Rafael's server as untrusted should not base tool use decisions on it.